Mei, a careful open-source contributor, clones a stranger's repository that includes a `.mcp.json` file. She wonders whether opening Claude Code there will launch the author's programs on her machine without asking.

That file lists project-scope MCP servers, programs that give Claude tools and that Claude Code starts on her computer. The first time she starts an interactive session in the repository, Claude Code asks her to approve the server, and normally it won't start the server until she does. Meanwhile `claude mcp list` shows the server as `⏸ Pending approval`.

One exception matters to her. Running `claude -p` with a single prompt skips this approval and starts project MCP servers right away. Before using `claude -p` in an unfamiliar repository, Mei should read the commands in `.mcp.json`.